A photo, a picture of a room, a pasted product link or a product name can each begin a search for tile or vinyl flooring in Claude. From a photo come products that look like it, from a room photo come the tiles in that room, and from a link or name come alternatives to that product. These abilities are listed for Flume, a Claude marketplace plugin for projects in the US.